**Practicing agent building without writing code**

Someone who wants practical experience building production agents on the Python version of the Claude Agent SDK, but who would rather not program, can get it by toggling switches, selecting from component lists and composing prompts while the SDK does everything else. The materials designed for this kind of practice are the Agent SDK Workshop, found in the repository `anthropics/agent-sdk-workshop`.